**`roles/aiplatform.user` for a self-hosted Managed Agents server**

`roles/aiplatform.user` is the role that the server's Google identity needs on the project when self-hosted Claude Managed Agents runs with `inference.provider: vertex`. The identity comes from Google Application Default Credentials, which means either the file named by `GOOGLE_APPLICATION_CREDENTIALS` or the service account attached by Compute Engine, Cloud Run, or GKE. The project itself must have the `aiplatform.googleapis.com` API enabled, along with the Claude models that you use.